**Q: I expected the Claude Tag Bundle `update` call to accept my plugin's files. Where does the upload parameter go?**

Uploading isn't the job of that call. The Bundle plugins endpoints in the Claude Tag API (beta, Claude Enterprise organizations only) work with a list of plugin IDs. They read the list of plugins that a Bundle loads in Slack, and they replace that list.

The plugin itself is handled by the Plugins API. Use it to upload a plugin, to change a plugin's contents, and to list your organization's plugins so that you can find their `plugin_` IDs. Once you have the ID, send it in the Bundle's `plugin_ids` together with every ID that the Bundle should keep, because an update replaces the whole list.